A policy that lapsed for non-payment gains no financial distress points in the desk_agent eval behind the latency cookbook in anthropics/claude-cookbooks, because that indicator covers only the items named in its row of the 5.1 fraud table. Likewise, a loss that is not theft, vandalism or hit-and-run falls outside the police report indicator. The invented Acme Insurance manual sets both limits in step 9.9, "Fraud score", of its desk settlement procedure.